**MCP servers without Dynamic Client Registration in Claude Code**

Some MCP (Model Context Protocol) servers that use OAuth lack Dynamic Client Registration. Claude Code addressed those servers on March 20, 2026, when version 2.1.81 updated its MCP OAuth implementation. The mechanism it added support for was the Client ID Metadata Document, known by the short form CIMD and by the number SEP-991.